High scores from human content experts, who judged generated dialogues for quality and educational value, helped decide which model an AI reading company adopted. The company benchmarked extensively across a variety of commercial and open-source models, and its Chief AI Scientist, Ran Liu, said Claude "performed exceptionally well." Claude's consistent scores made it the clear choice, in the words of Anthropic's case study on Amira Learning, though no specific Claude version is identified there.